Every Monday morning, a sales operations analyst named Viktor assembles a pipeline summary by hand and pastes it into the team's Slack channel. When he is sick or travelling, the summary doesn't go out.

Claude Tag can take this over as a standing digest, meaning a scheduled post that repeats. One message sets it up:

```text
@Claude every Monday at 9am, post a pipeline digest: deals that moved stage last week, deals stalled more than two weeks, and renewals due in the next 30 days.
```

After Viktor sends that single message, the digest is posted to the team channel every Monday. The channel needs a Go-to-market connection such as Salesforce, HubSpot or Gong, which pulls the account and deal records behind the digest. Scheduled work like this can be listed or cancelled later.